A feature gap that causes customers pain, a workflow that doesn't match what they expect, a pending design decision or competing customer needs that must be prioritized all call for product management's attention. Senior support raises such cases with a description of the customer's use case, the business impact, how often the request comes up and, where it is known, any competitive pressure. This route is L2 → Product (L2 being senior support), one of the paths in the customer-escalation skill from Anthropic's customer-support plugin in the anthropics/knowledge-work-plugins repository.